# How to proxy updates and external sign-in for Claude Desktop on 3P

Setting `egressProxyUrl` or `egressProxyPacUrl` in managed configuration pins the proxy that Claude Desktop on 3P itself uses, called the app proxy (without either key, the app proxy comes from the OS settings). App updates and some sign-in flows involve components outside the app, and those need separate handling.

1. **Allow the update hosts twice on macOS and Windows.** The update check and download touch two proxies. The app reaches the update hosts through the app proxy, and the platform's updater follows the OS proxy settings. Both must permit those hosts.
2. **Close the direct update path if you need to.** On macOS and Windows, either configure the OS proxy on the device, or distribute updates yourself with `disableAutoUpdates`.
3. **Configure the package manager on Linux.** Updates there obey the package manager's own proxy configuration.
4. **Push OS proxy settings for brokered Microsoft Entra sign-in.** The broker is Company Portal on macOS and Web Account Manager on Windows. Both follow the OS proxy settings, so deliver those settings through the MDM that manages the device.
5. **Set a browser policy for pages opened outside the app.** Some sign-in flows open the system browser, which applies its own proxy settings. Those normally track the OS. To fix them in place, use the browser's policy, such as `ProxySettings` in Chrome or Edge, or the device's network profile.

In-app sign-in needs none of these steps, since it travels through the app proxy.